**"Perform operations on channels" and "List channel activity logs" in Zoom Team Chat**

"Perform operations on channels" is a Zoom Team Chat endpoint whose granular OAuth scope is `team_chat:update:archive_channels` or `team_chat:update:archive_channels:admin`. "List channel activity logs" has a single listed scope, `team_chat:read:list_channel_activity_logs:admin`, with no form lacking the `:admin` suffix. Both rows appear in the granular scopes reference of the partner-built Zoom plugin for Claude, stored in the anthropics/knowledge-work-plugins repository.